**Decision guide: ending an `org:admin` session in the `ant` CLI**

An admin sign-in to a Claude Console organization, such as `ant auth login --profile admin --admin`, changes the CLI's active profile, and the commands around it change environment variables. Cleanup depends on information gathered beforehand: run `ant profile list` prior to signing in, and write down the profile with the asterisk beside it. That is the active profile, and it is the one to return to.

**First question: does a profile exist besides the one you signed in under?**

| Answer | Action | Effect |
| --- | --- | --- |
| Yes | Reactivate the profile you noted, for example `ant profile activate default` | The earlier profile is active again |
| No | `ant auth logout --all` | Tokens are revoked on the server, all profiles and credentials are removed, and the sign-in profile no longer stays active |

**Second question, if you switched back: will your next admin session use the same credential?** The credential for the sign-in profile is still stored on disk. If you won't need it, pass the profile's name to the logout command, as in `ant auth logout --profile admin`. Its tokens are revoked on the server and the credential is deleted.

**Third question: do you want to keep the shell?** The session began with `unset ANTHROPIC_API_KEY` and an `export` of `ANTHROPIC_AUTH_TOKEN`, and for that reason it should have run in a shell kept for administration. No other shell saw those two changes. Close the shell to discard them, or stay in it, run `unset ANTHROPIC_AUTH_TOKEN`, and set `ANTHROPIC_API_KEY` again if you use one.